Citations marked `[web search — verify]` or `[model knowledge — verify]` carry higher fabrication risk, so a reviewer should check them first. Other tags identify other origins: `[user provided]` for the counterparty draft or house files, and `[Westlaw]`, `[statute / regulator site]` or the name of the MCP (Model Context Protocol) tool for results from a legal research connector. Every statute, regulation, case or treatise in the memo gets a tag, and none may be removed or merged. This attribution scheme is part of the `/ip-clause-review` skill in Anthropic's claude-for-legal repository.